**MCP Logging: security rules**

MCP Logging, deprecated as of Model Context Protocol version `2026-07-28`, places hard limits on the content of the log messages that servers send to clients. A log message MUST NOT contain credentials or secrets, personal identifying information, or internal system details that could aid attacks. Four further practices are recommended: implementations SHOULD rate limit messages, validate all data fields, control log access, and monitor for sensitive content.